**Do I need to copy a `<region>` block five times in my Claude prompt if I want several regions back?**

One sample block is enough. Write the element once and put `...` after it to mark it as repeating:

```xml
<regional_performance>
    <region>
        <name>Region Name</name>
        <revenue>$0.00</revenue>
        <growth>0.0%</growth>
    </region>
    ...
</regional_performance>
```

Anthropic's sales-report example uses this marker after `<product>`, `<region>` and `<item>`. Claude returned three of each: three products, three regions (APAC, EMEA and Americas) and three action items. Every entry kept the structure of its sample, so each region had `<name>`, `<revenue>` and `<growth>`. That example also prefilled the reply, meaning it wrote the opening of the `Assistant` turn, which Claude 4.6 and later models and Claude Mythos Preview don't support.